**720p and 1366×768 as lower-cost computer use settings**

720p and 1366×768 are image resolutions that lower the cost of computer use on Claude Sonnet 5 while keeping strong performance. They are aimed at workloads that are particularly cost-sensitive. Neither is guaranteed to be ideal for a given use case, so run your own tests. Experimenting with the effort parameter, which trades capability for speed and lower token spend, can also help tune how the model behaves.